When a Claude marketplace plugin carries the Verified developer tier, Anthropic has verified the identity of the developer behind it. One plugin with this tier is filed under both Marketing and APIs and handles paid campaigns on Meta Ads, TikTok Ads, LinkedIn Ads, Pinterest Ads and Snapchat Ads. Its developer is Windsor.ai, and its name is Windsor.ai for Social Ads.